A security coordinator at a growing software company tracks credentials in a shared spreadsheet. It began with four rows and now has eighty, including many Claude API keys, and he cannot say who opened or edited which one.

This is the stage at which a Key Management System (KMS) is worth adopting. A KMS is a centralized solution for storing, accessing and managing secret keys, API keys included, and it helps as an organization scales and its secrets multiply. It keeps all secrets in one secure, encrypted location. Fine-grained access controls decide who can view or use a specific key, and audit trails track all access and changes, which is the record his spreadsheet lacks. A KMS also makes regular key rotation easy, and many KMS solutions integrate with popular cloud platforms and development tools.